**Worked example: approving a member's request for a higher spend limit**

Jane Smith belongs to a Claude Enterprise organization and has asked for a higher spend limit, the cap on her usage credit spending over a recurring period. Her request has the ID `slir_01AbCdEfGhIjKlMnOpQrSt` and is pending. An admin resolves it with the Claude Enterprise Admin API, which is in public beta for organizations on Enterprise plans with usage credits enabled. The Admin API key needs the `write:spend_limits` scope.

Requests carry no requested amount, so the admin chooses the new limit and sends it as a string in minor units. This call also tells Anthropic not to email Jane about the approval:

```bash
curl -X POST "https://api.anthropic.com/v1/organizations/spend_limit_increase_requests/slir_01AbCdEfGhIjKlMnOpQrSt/approve" \
-H "x-api-key: $ANTHROPIC_ADMIN_KEY" \
-H "content-type: application/json" \
-d '{"amount": "75000", "suppress_notification": true}'
```

Two things change: a per-user spend limit of `"75000"` is written for Jane, and the request moves to `approved`. The response is the `spend_limit_increase_request` object with one extra field, `spend_limit`. An excerpt follows:

```json
{
  "status": "approved",
  "resolved_at": "2026-05-11T10:05:02Z",
  "resolved_by": {
    "type": "scoped_api_key_actor",
    "scoped_api_key_id": "apikey_01ZyXwVuTsRqPoNmLkJiHg"
  },
  "spend_summary": null,
  "spend_limit": {
    "type": "spend_limit",
    "id": "spl_01RsTuVwXyZaBcDeFgHiJk",
    "scope": { "type": "user", "user_id": "user_01AbCdEfGh" },
    "amount": "75000",
    "currency": "USD",
    "period": "monthly"
  }
}
```

In this example, `resolved_at` holds a timestamp and `resolved_by` identifies a scoped API key. The `actor` field, left out of the excerpt, describes Jane herself as a `user_actor` with `user_id`, `name` and `email_address`. The `spend_summary` field is null, and the newly written limit appears under `spend_limit` with its own `spl_` ID.